**Chatbase agents and Claude compared: who does what**

Two kinds of AI appear when a team uses the Chatbase plugin from the Claude marketplace. Chatbase agents are the chatbots that serve the team's customers. Claude, connected through the official Chatbase MCP server (the connector that gives it Chatbase tools), works for the team inside its workspace. The descriptions of the agents below come from Chatbase's listing.

**Customer contact.** Chatbase agents run as phone-based AI voice agents and as live chat on a website, email, Slack, Messenger, Instagram and WhatsApp. They hand customers to humans through HubSpot, Salesforce or the Chatbase help desk. Claude's side is help desk ticketing: it can create, read, search and update tickets, send replies to customers, leave internal notes, and check statuses and teams.

**Sales and leads.** The agents carry out ecommerce actions, with Stripe refunds and Shopify orders as examples. They also generate and capture leads, which are sent on to Zapier or a CRM. Claude can read those leads, along with the customer data that the agents collect, for follow-up in the CRM.

**Performance.** The agents hold the conversations, and Claude can view analytics about them for each agent: conversations, sentiment, escalations and ratings.

**The agents themselves.** Claude can create new support agents, clone existing ones and update them. A business might keep one agent per store or per brand, and an agency might keep one per client. Configuring an agent's actions and widgets is also within Claude's reach.